**Cooke (seafood company)**

Cooke is a family seafood business that was founded in 1985 in Blacks Harbour, New Brunswick. Anthropic's article on monday.com, dated August 20, 2026, profiles Cooke as a customer that uses Claude and monday together. According to that article, the business began as a single farm site with 5,000 salmon and has grown into the world's largest family-owned seafood company, with operations in 16 countries.